Handed an unfamiliar codebase on his first week, a volunteer maintainer for a community theater's ticketing site knows what he wants, fewer booking errors, but not where to begin or what he must set up.

Starting a redesigned Claude project, a beta feature Anthropic introduced in Claude Code on September 17, 2026, asks two things of him: he selects a goal, and he selects the repo or context that the work concerns. He does not need a task list ready, because Claude begins by suggesting work it can pick up right away. Five parts of the setup are his to configure: the project's cloud environment, its connectors, its plugins, its instructions and its model.